The Claude Code champion kit is Anthropic's guide for a champion, a team member who uses Claude Code well, talks about it openly and makes it easy for colleagues to follow. On the question of where to share discoveries, its advice is to post wherever the team already reads. An engineering channel, a standup thread and a pull-request description all qualify. The stated goal is to place examples in the path of normal work rather than to create a new destination.